A game developer named Kofi leaves a Claude Code conversation open while he spends the afternoon in playtest meetings. A teammate mentions that conversations left alone can get summarized, and Kofi is puzzled, since he thought summarizing only happened when a conversation grew too long.

Both triggers exist. Claude Code compacts automatically when a conversation approaches the auto-compact window, the point of fullness where the automatic pass starts. It can also compact a conversation that has been left idle, and this second behavior is called idle compaction. Compaction means that Claude Code summarizes the conversation history to fit the context window, which holds everything Claude knows about the session. If Kofi returns from his meetings and finds the history summarized, idle compaction is one possible cause, alongside the size-based pass.